**Q: Where's the unpause option for an archived scheduled deployment? I retired its agent last week on self-hosted Claude Managed Agents and want the schedule running again.**

Unpausing applies to the paused state, and yours is archived. Retiring the agent caused it: the server archives a scheduled deployment when that deployment's agent is archived.

The fix for this state is a replacement. Create another scheduled deployment and give it an active agent.

Paused is a separate case. The server pauses a scheduled deployment when something it uses, such as an environment or a vault, is archived or missing, and then its creator fixes the error and unpauses it.